**What `root-cause-capa` receives and what it passes on**

To get data from `ncr-writeup` through `root-cause-capa` and on to `supplier-quote-request`, Claude for Manufacturing needs two defined handoffs. In the first, used in chains 2 and 5, `root-cause-capa` is the consumer and `ncr-writeup` the producer. In the second, used in chain 5, `root-cause-capa` becomes the producer and `supplier-quote-request` reads its output. The contract files defining these two shapes are `ncr.md` and `supplier-caused-flag.md` respectively.